**HubSpot object type IDs**

Object type IDs are short codes that can replace an object type's name in a HubSpot CRM API URL. The hubspot-api skill reference in Anthropic's claude-tag-plugins repository lists them as follows: contacts `0-1`, companies `0-2`, deals `0-3`, tickets `0-5`, products `0-7`, line_items `0-8`, quotes `0-14`, communications `0-18`, feedback_submissions `0-19`, tasks `0-27`, notes `0-46`, meetings `0-47`, calls `0-48`, emails `0-49` and leads `0-136`.

```
GET /crm/v3/objects/deals
GET /crm/v3/objects/0-3
```

The two requests shown both list deals.